**`signature` on a `thinking` block**

`signature` is the field that carries the reasoning in a Claude API `thinking` block, whose `thinking` text is empty by default. A serializer that omits blocks with empty text is therefore filtering thinking blocks. On models with preserved thinking, such as Claude Fable 5.2, code that filters or reorders `thinking` or `redacted_thinking` blocks is a source of breaks. The blocks that are kept must form a contiguous window of the original sequence: dropping from the front or back is fine, while a removal from the middle or a reorder fails the block after the gap.